**Reusing one long reference text across cited Claude requests**

A support tool that sends the same technical manual with every question can have the Claude API cache that manual while answers keep their citations. The manual must reach the minimum cacheable length. The citation blocks that come back are not directly cacheable, so the marker belongs on the document they reference. This Python block goes at the top level of a message's `content` list:

```python
{
    "type": "document",
    "source": {"type": "text", "media_type": "text/plain", "data": manual},
    "citations": {"enabled": True},
    "cache_control": {"type": "ephemeral"},
}
```

The field that caches the manual for subsequent requests is `cache_control`.